**When an email domain leaves the organization**

If an email domain such as "example.com" is removed from an organization, the Claude Compliance API activity feed records the removal and can report the domain's name in a field called `domain`. The name is not guaranteed, since `domain` is optional and accepts null. These removals appear as `OrgDomainRemoved` objects under the activity type `org_domain_removed`. A request limited to them looks like this:

```
GET /v1/compliance/activities?activity_types[]=org_domain_removed
```